**A conversation about two admin tasks and one Mac**

Lena and Tomás manage a Claude Console organization. They have a nightly job to automate and a few manual changes to make today.

**Tomás:** Can the nightly job sign in with the `ant` CLI to get a token with the `org:admin` scope?

**Lena:** The CLI sign-in is meant for a person at a terminal. Our job runs on a platform that has an identity provider, so it should use Workload Identity Federation, or WIF. An admin creates a federation rule that grants `org:admin`, and the job obtains its token that way.

**Tomás:** And for today's manual changes, I sign in myself?

**Lena:** You can, because you hold the admin role. Without that role a person can't sign in with the scope. Keep in mind how far it reaches. Your everyday sign-in works in a single workspace, whereas an admin sign-in can change things across the organization.

**Tomás:** I installed `ant` a while ago. Is that copy fine?

**Lena:** You need the latest version. Run `ant --version` and compare the result with the newest release at https://github.com/anthropics/anthropic-cli/releases. There's a curl script for macOS, Linux and WSL, a Homebrew install for macOS, and `go install` for building from source.

**Tomás:** I'm on a Mac, and I have Go too.

**Lena:** Then Homebrew is one line:

```bash
brew install anthropics/tap/ant
```

Building from source takes Go 1.26.11 or later. The binary lands in `$(go env GOPATH)/bin`, so add that directory to `PATH` if it's missing:

```bash
go install github.com/anthropics/anthropic-cli/v2/cmd/ant@latest
export PATH="$PATH:$(go env GOPATH)/bin"
```